Workspaces are a feature of Anthropic's Developer Console for the Claude API, added on September 10, 2024. They give an organization four kinds of control. An organization can set custom spend limits or rate limits, gather API keys into groups, follow usage project by project, and decide who has access by assigning user roles.